A provisioning script that assigns rate limits to new Claude Platform workspaces should not assume that every saved value takes full effect. When the script sets a workspace limit higher than the organization's, the value is stored, and the lower of the workspace and organization values is enforced. The script can read the current organization and workspace rate limits through the same interface that it uses for setting workspace limits: the Rate Limits API.